"What should we discount to clear last season's inventory?" is the kind of question a store operator can ask and have answered from the store's own data. The same agent reports on which products sell and which do not, watches stock levels and raises issues unprompted (an item near selling out ahead of a promotion is Anthropic's example), suggests prices and promotions drawn from past sales, and writes draft marketing campaigns. Anthropic calls it the merchant agent, one of two agents in its commerce blueprint.